**`future_timestamp` in data-consolidate**

`future_timestamp` is the flag that data-consolidate, a Claude for Manufacturing skill, puts on rows when a source has a created, last-modified or transaction date later than the run time. This is a critical freshness finding: the source's clock is ahead or its data was seeded with future dates, so none of its `as_of` values can be trusted. The banner reports it by source with the latest such timestamp. That source gets no "data as of" or age, and its dates set no window. The rows stay. A future due, promised or delivery date is a commitment, not this finding.